# Code review: authorization server metadata for a Claude connector

The function under review is TypeScript from the example Express server for lazy authentication, where an MCP server defers OAuth until Claude calls a protected tool. It produces the RFC 8414 metadata that Claude fetches after reading `authorization_servers`.

```ts
function authorizationServerMetadata() {
  return {
    issuer: BASE_URL,
    authorization_endpoint: `${BASE_URL}/authorize`,
    token_endpoint: `${BASE_URL}/token`,
    scopes_supported: ["profile", "orders:read"],
    response_types_supported: ["code"],
    grant_types_supported: ["authorization_code", "refresh_token"],
    token_endpoint_auth_methods_supported: ["none"],
    code_challenge_methods_supported: ["S256"],
    client_id_metadata_document_supported: true,
  };
}
```

**On the route.** This belongs at the RFC 8414 well-known path, which for this example's issuer is `/.well-known/oauth-authorization-server`.

**On `client_id_metadata_document_supported: true`.** This advertises support for Client ID Metadata Documents (CIMD), where Claude's `client_id` is a URL that the server fetches. If the project later adopts a real issuer, that issuer's metadata needs the same flag for Claude clients to onboard without registration.

**On `token_endpoint_auth_methods_supported: ["none"]`.** Don't drop this line. Claude normally selects CIMD only when it finds both this `"none"` value and the flag above. Otherwise it goes looking for a `registration_endpoint`, which this metadata doesn't have.

**On the `/token` handler.** Advertising `"none"` carries an obligation. Claude's CIMD client authenticates here as a public client with `token_endpoint_auth_method: "none"`, so the token endpoint must accept requests protected by PKCE alone, without a client secret.

**On confidential clients.** Metadata that lists `private_key_jwt` opens another route: Claude can then present a second, confidential metadata document instead.